**Build a harness or adopt one: the questions behind Greptile's decision**

An agent harness is the orchestration layer that directs an agent's work with its tools. Greptile, which makes AI agents for pull request review, considered writing its own and chose the Claude Agent SDK. Its reasoning, as recorded in Anthropic's customer case study, can be read as four questions.

**Where does the team's time create value?** Greptile was a team of 10 engineers. Co-founder and CEO Daksh Gupta said, "It became clear to us that the value was to spend all of our time building better tools for code review."

**How closely are harness and model tied?** Gupta's view was that they go together: "It was clear to us that models and harnesses would be coupled, and the models were the best." He added, "That was a really big advantage for the Anthropic SDK."

**What gets built with the time saved?** Greptile does not maintain harness infrastructure. Its engineering hours go into better codebase understanding, smarter similarity detection and richer git history analysis. In Gupta's words, "The Agent SDK has allowed us to ship faster with far more cost effectiveness and allows us to focus deeply on building specialized tooling."

**What happens to running costs?** Following the shift, Greptile's prompt cache hit rates were close to 90%, which lowered costs for the company and for its self-hosting customers. Those who run Greptile on their own Anthropic instances can extend AI code review to larger scale without a proportional increase in cost.